To review placement, find outliers and check pay figures against the market, an HR team can supply its data either as an uploaded CSV file or as comp bands pasted into the conversation. Claude is then directed to perform the placement analysis, outlier identification and market comparison. Those instructions come from the `/comp-analysis` skill of the HR plugin in Anthropic's anthropics/knowledge-work-plugins repository.